**Static component specifications in the Canopy build plan**

Canopy is a JIRA-like project management application described in `prompts/canopy/BUILD_PLAN.md`, a file in Anthropic's riv2025-long-horizon-coding-agent-demo repository. The repository was built for the AWS re:Invent 2025 demo and is now archived. Its build plan fixes the look of Canopy's interface components down to exact values.

Text inputs show how precise the plan is. A single-line input is 36px tall, has 8px 12px padding, and carries a 1px solid #E5E1DB border with a 6px radius. On focus the border changes to #D4A373 and gains a 2px ring.

Overlays come in two kinds. A modal sits over an rgba(0, 0, 0, 0.5) backdrop, has a 12px border radius and 24px padding, and is capped at 500px (small), 680px (medium) or 900px (large). It appears with a 200ms fade-in while scaling up from 0.95. A slide panel is 680px wide, the same as the medium modal's maximum; it enters from the right over 250ms ease-out and leaves over 200ms ease-in.

Small markers have their own rules. Badges are pill-shaped, 20px high and set in 11px text, and a label badge uses the label's color at 15% opacity as its background. Avatars are circles of 24px, 32px or 40px with uppercase initials, and a 2px white border separates them when they overlap in a group.

Icons come from the Lucide React library, drawn with a 2px stroke at 20px by default, 16px when small and 24px when large. Each issue type has its own symbol: a lightning bolt for Epic, a bookmark for Story, a bug icon for Bug, a checkbox for Task and a smaller checkbox for Sub-task.